# Practice questions: operating ZDR for end customers approved by Anthropic

A vendor on the Claude API has end customers who apply to Anthropic for zero data retention (ZDR). It keeps a ZDR workspace and a 30-day retention workspace, and each customer has a user profile whose `data_retention_exemption` status shows the approval.

**1. Northwind reports that it was approved, yet its status isn't `active`, and the response offers no reason. What is the order of checks?**

Start with Northwind's application: in review, declined, or still approved. Next, ask whether Northwind linked the profile to the organization Anthropic approved. Third, the vendor verifies that it meets every prerequisite, accepted the Platform Zero Data Retention terms, and set `access_type` to `application`. If Northwind is approved and the status still hasn't become `active`, the vendor's account team can have Anthropic check the profile.

**2. The status turns `active` on Monday, and the vendor reroutes on Thursday. When does ZDR begin?**

It begins on Thursday, once Northwind's requests go through the ZDR workspace. The vendor should tell Northwind that the move, not the approval, is the starting point.

**3. Northwind's staff use the product internally, and Northwind also serves Claude to its own customers. What moves?**

Only the internal requests move. The rest stay under 30-day retention.

**4. The vendor later stops offering Northwind ZDR. Can it reroute and then send a notice?**

That order is backward. Northwind is told first, and its requests then go to the 30-day retention workspace.